Dana created a share link for a Claude Code session so a teammate could see a bug hunt. Later she ran `/resume` in her terminal to open a different conversation, and her phone lost its connection at that moment.

This is intended behavior of Remote Control, the feature that links claude.ai/code or the Claude app to a Claude Code session on her machine. If the connected session has a share link, or Claude Code can't check for one, Remote Control disconnects when `/resume` or `/teleport` opens another conversation. People holding the link would otherwise see that conversation. (`/resume` switches conversations, and `/teleport` pulls a cloud session into the terminal.)

To connect the newly opened conversation, she runs this in her terminal:

```text
/remote-control
```

The share link check requires Claude Code v2.1.324 or later.